A cloud architect planning next quarter's reliability work first needs an inventory: which teams and environments exist, what the services look like, and where the risks lie. He checks whether Claude's connection to Steadybit, the chaos engineering platform, covers that groundwork. The Steadybit connector includes eight tools for discovery and reliability insight:

```
get_action
get_service
get_service_risk_report
get_reliability_advice
get_target
get_target_stats
list_environments
list_teams
```

In Steadybit, targets are hosts, containers, Kubernetes workloads and cloud resources, and chaos actions are what teams are allowed to use against them. Whatever Claude retrieves with these tools is limited to the architect's own permissions, since the connector acts as him.